**"No data" on the floor view**

"No data" is the label that the `daily-production-report` skill of the claude-for-manufacturing plugin puts on a machine in the floor view, the schematic that draws each machine's figures where it sits, when that machine has no row in the figures block. The floor layout contract specifies that such a machine is shown in grey and is left out of every average. It is never shown as 0%.